**We have a fairly big in-house design system, and I'm curious how much Tseha actually tells Claude about our components. Is it just a list of names, or more than that?**

It is more than names. Tseha, a listing in the Claude marketplace that delivers an organization's development standards to Claude, provides component information at two levels. The first is the full list of UI components in the organization's design system, with import paths and usage context. The second is a complete specification for each component, which covers four things: props, variants, examples and anti-patterns. Props are the inputs a component accepts, and anti-patterns are ways of using it that should be avoided, so a spec describes misuse as well as correct use.